**Project tag values: size, edges and reserved prefix**

Project tag values sent through the Claude Admin API (a beta feature) have a minimum of 1 character and a maximum of 256. Spaces and commas are permitted. Whitespace can't be the first or the last character. The prefix `anthropic:` is off limits at the start of a value, and the check ignores case, so an uppercase or mixed-case spelling is refused as well.